**`claude plugin disable` and `claude plugin enable`: dependency enforcement**

`claude plugin disable` and `claude plugin enable` began enforcing plugin dependencies in Claude Code 2.1.143. The disable command refuses when another enabled plugin depends on the target, and it shows a copy-pasteable disable-chain hint. The enable command force-enables transitive dependencies, meaning the plugins the target depends on directly or through other plugins.